Claude in Chrome became generally available on every paid Claude plan, Anthropic announced on August 26, 2026. The same announcement said that Claude could now take actions in the browser autonomously, instead of needing the user's approval for each one. Before any action is performed, a safety classifier validates it to make sure that it is safe and that it matches what the user asked for.